**Ages ago I wired AGENTS.md into Claude Code by hand: one repo has a CLAUDE.md with `@AGENTS.md`, another has CLAUDE.md as a symlink to AGENTS.md. Must I undo these now?**

Neither needs urgent cleanup, although Claude Code v2.1.277 and later can read `AGENTS.md` directly.

The `CLAUDE.md` with the `@AGENTS.md` import can stay. If that line is all it contains, you can remove the file. Keep it when some of your sessions can't load `AGENTS.md` directly, for example on older versions or with the built-in plugin that reads `AGENTS.md` disabled.

For the symlinked `CLAUDE.md`, do nothing or delete the link. Claude reads the content once in both cases.